`{"type": "computer_toolset_20260801"}` is the `tools` entry that enables computer use on Claude Haiku 5.5 in the Messages API. It takes the place of `computer_20250124`, the tool Claude Haiku 4.5 uses together with the `computer-use-2025-01-24` beta header. Claude Haiku 5.5 answers the old tool with a 400 error. Migrating means dropping that header and swapping the entry:

```json
{"type": "computer_toolset_20260801"}
```

The swap is not the whole job. The integration also needs the remaining request and agent-loop changes that make up the migration from `computer_20251124`.